tres-cost-basis, a skill in the TRES Finance plugin for Claude Code, lists nine kinds of operation. It can check the status of the cost basis calculation, view or change the strategy, trigger a recalculation, review financial issues, and manage reevaluations and impairments. It can also set bulk fiat prices, configure spec-ID lot disposal rules, show cost basis results per asset, and export cost basis reports.